To cap how severe a coding agent incident can become, the limit has to come from the agent's environment. "The agent is instructed not to leave the working directory" is a weak answer on this point. Strong answers combine network-layer egress allowlisting with either a separate isolated VM per session or kernel-level sandboxing that admins can make mandatory and set to fail closed. Anthropic describes this as bounding the blast radius in "The enterprise guide to securing coding agents," dated November 23, 2026.